`ant beta:worker poll --on-work` containers let `EnvironmentWorker.handle_item()` run without arguments. The method services one already-claimed work item for a self-hosted Claude Managed Agents environment, and it fills in missing values from these fallbacks:

- IDs: `ANTHROPIC_WORK_ID`, `ANTHROPIC_ENVIRONMENT_ID`, `ANTHROPIC_SESSION_ID`
- Key: the worker's own `environment_key`, then `ANTHROPIC_ENVIRONMENT_KEY`
- Per-session secret: `ANTHROPIC_WORK_SECRET`

The same holds for the `.handleItem()` and `.HandleItem()` spellings in other Anthropic SDK languages.